**I'm reconciling Claude costs against our invoice. Which numbers can I trust to line up? My totals by project tag don't.**

Three sources should closely match your invoice for a Claude Team or Enterprise organization: Analytics chat, the Analytics API, and spend reports exported from the analytics dashboard. Spend grouped by project tag is the exception and may not match, so a gap there doesn't by itself point to a billing error. Reconcile from one of the three sources instead. If you pull data through the Analytics API, the export from its cost and usage endpoints includes both discounted price and list price, so check which of the two you are comparing.